**Q: I use Claude Code in VS Code, and I assumed that rejecting a plan closes the plan preview so I'd have to start over. Is that how it works?**

Not since Claude Code 2.1.47. That release changed the VS Code plan preview so that it stays open when you reject the plan, which lets Claude revise it. It brought two other improvements to the same preview. The preview updates automatically as Claude iterates on the plan, and commenting is enabled only when the plan is ready for review, so you can't comment before that point.